**Q: I'm writing a helper inside the Anthropic TypeScript SDK, and checking the wording of the error message looks like the easiest way to spot one particular failure. That's acceptable, isn't it?**

It isn't. CLAUDE.md, the contributor guide in the anthropics/anthropic-sdk-typescript repository, says never to tell failures apart by matching the text of an error, because that text changes without notice. A failure worth handling separately should have a type or value to match on. Two related rules in the guide apply to the same helper: keep secrets out of errors, logs, and debug output, and remember that library code never prints to stdout.